**Output schema errors from the Rust MCP client**

"Tool {name} declares an output schema but returned no structured content" means that a Model Context Protocol (MCP) tool with an `outputSchema` sent back a non-error result whose `structured_content` is missing. "Structured content from tool {name} does not match its output schema: {error}" means the data was present but failed this `jsonschema` check:

```rust
validator.validate(structured)
```

Error results never trigger either message. In the Rust tutorial client `mcp-client-rust`, both are raised with anyhow's `bail!` macro inside `validate_tool_output`.